Parcels, owners, zoning, buildings and contacts are among the kinds of data that can go into a geospatial research project about places in the United States. So are businesses and points of interest, schools, roads and land use. These are the categories that MAIA, a research engine in the Claude marketplace, says its data can include. MAIA also states that its agent is able to locate and add public map layers that suit the work.